Grouping skills into category folders looks tidy, but a file at `.claude/skills/tools/code-review/SKILL.md` sits too deep for Claude Managed Agents to discover in a mounted GitHub repository. Dropping the folder altogether, as in `.claude/skills/SKILL.md`, fails as well, and so does a `skills/` directory outside `.claude`. A package subdirectory's own `.claude/skills` is not discoverable either, although its skills may surface as the agent reads files in that subtree. The location that works is one level deep at the repository root: `.claude/skills/<skill-name>/`.